A stateless core, hardened authorization and graduated official extensions all arrived together in one release of the Model Context Protocol. That release went live on July 28, 2026, the same day Anthropic announced it, and Anthropic said Claude products were receiving support for it through a rollout then under way. It was the protocol's fifth spec release, and its name follows its date: MCP 2026-07-28.